**The `extract(value, ExpectedType)` helper**

`extract(value, ExpectedType)` is a host-brokered helper that a Model Context Protocol (MCP) host can expose in programmatic tool calling (sandboxed, model-written code) for tools without an `outputSchema`. It is meant for single-shot calls outside loops. The host exposes it through the same stub-interception path as MCP tool calls, so the sandbox never opens a network connection. It routes to a small model, for example Claude Haiku or Gemini Flash, to coerce the value into `ExpectedType`. The helper adds per-call latency and can hallucinate or drop fields, so validate the result against `ExpectedType` before use.